**Q: Parsing server logs with Claude. I need timestamps and IP addresses as properly shaped strings. I assumed the `format` keyword was unsupported in structured outputs?**

It's supported for ten values. A schema for the Claude API's structured outputs, which hold a response or a tool input to a JSON schema, can use these string formats: `date-time`, `time`, `date`, `duration`, `email`, `hostname`, `uri`, `ipv4`, `ipv6` and `uuid`.

A log entry could look like this:

```json
{
  "type": "object",
  "properties": {
    "logged_at": {"type": "string", "format": "date-time"},
    "client_ip": {"type": "string", "format": "ipv4"},
    "server": {"type": "string", "format": "hostname"}
  },
  "required": ["logged_at", "client_ip", "server"],
  "additionalProperties": false
}
```

You may be thinking of the string length constraints `minLength` and `maxLength`, which structured outputs don't support.